**Q: I'm writing error handling for the Claude API call that approves spend limit increase requests. I assumed the specific error name would arrive in a response header. Where is it really?**

It is in the response body, not in a header. When the Approve Spend Limit Increase Request endpoint (POST `/v1/organizations/spend_limit_increase_requests/{spend_limit_increase_request_id}/approve`) fails with an endpoint-specific error, the code is the value of `error.details.error_code`. Parse the body, open the `error` object, then `details`, and read `error_code`.

For this endpoint, the specific value to match is `sandbox_egress_restricted`, which comes with HTTP status 403. Keep a fallback branch in your handler as well, because the endpoint can also respond with the general HTTP errors that any Claude API method can return.